Declaring the `elicitation` capability commits a Model Context Protocol (MCP) client to supporting at least one mode, either `form` or `url`, under the 2026-07-28 specification. For backwards compatibility, an empty capabilities object counts as support for form mode only. Servers MUST NOT send elicitation requests in a mode that the client does not support, so the client below may not be sent URL mode requests.

```jsonc
{
  "_meta": {
    "io.modelcontextprotocol/clientCapabilities": {
      "elicitation": {}, // Equivalent to { "form": {} }
    },
  },
}
```